**Q: If `start_return` already enforces the rules in the Tamberwick Home support desk example, why does the `returns` skill spell out the policy? And can the agent bend it for a persuasive customer?**

The policy is there so the agent can explain an outcome, while the `start_return` tool does the checking. In Anthropic's anthropics/single-agent-loop-kit repository, the `returns` skill lists the made-up company's sample rules: items can be returned within 30 days of delivery, final sale items cannot be returned, and an undelivered order cannot be returned yet.

Bending is ruled out. The skill states, "There are no exceptions." When a customer asks for one, the agent is to say plainly that it can't and identify the rule that applies. A customer pleading to return a final sale item would hear that final sale items cannot be returned.